The proposal-builder skill in Anthropic's Small Business plugin ties a proposal's tone to the shared voice profile, a file that describes how the business owner writes. Claude is told to match that profile. If no profile exists yet, the instruction is to ask for three emails the owner was happy with. Should the owner decline, Claude is to write plain and neutral and say that the proposal is un-voiced. The skill's rule is explicit: "Never invent a personality."